**Q: Our plugin marketplace lives in a GitHub repo. Can you show a complete settings file that turns on its Claude Code suggestions?**

Put this in `managed-settings.json`, substituting your own marketplace name and repository:

```json
{
  "extraKnownMarketplaces": {
    "your-marketplace": {
      "source": {
        "source": "github",
        "repo": "your-org/your-marketplace"
      }
    }
  },
  "pluginSuggestionMarketplaces": ["your-marketplace"]
}
```

The `extraKnownMarketplaces` entry registers the organization's marketplace from the GitHub repository, and `pluginSuggestionMarketplaces` allowlists it so Claude Code can suggest its plugins. Use the same name in both places. A marketplace other than the official Anthropic one needs both the allowlist entry and a source declaration. Plugins are then suggested when the `relevance` signals in their `marketplace.json` entries match a session, and Claude Code doesn't install them automatically.